When the IT director of a school district retires, a developer tries to script the handover in Claude Enterprise (claude.ai): demote the outgoing director and promote her deputy to owner. Both requests come back with a 400.

This is how the Claude Admin API's role update, `POST /v1/organizations/users/{user_id}`, is meant to behave. It sets only `user` or `managed`. It rejects changes to anyone who holds an administrative role (`owner`, `membership_admin` or `primary_owner`), and it rejects attempts to assign one. Those roles are managed in claude.ai organization settings, so the handover has to happen there.

A third cause produces the same status: if the organization's identity provider manages roles, through advanced SSO or advanced SCIM provisioning, role updates return 400 for ordinary members too.